**Error says to contact an IT administrator. Is this our company's firewall?**

My code in a Claude Managed Agents cloud sandbox with `limited` networking calls the Claude API and receives this 403:

```
Access restricted by network policy. Contact IT Administrator.
```

I was about to open a ticket with our network team.

**Answer:** The Claude API sends this message itself. In Claude Managed Agents (beta), some calls from a `limited` sandbox are restricted and fail with 403. Vault and memory requests have their own specific messages, and the remaining restricted 403 calls get the text that you pasted. Adding hostnames to `allowed_hosts` doesn't resolve it. Keep `limited` networking in place and move the failing call out of the sandbox.